Why did the agent never get the files? Kwame, who maintains data tooling for an agricultural cooperative, attached harvest spreadsheets from S3 to a session, and the request that created it went through without complaint. He needs to know where a problem with those files would show up.

In the beta Claude Managed Agents API for Amazon Bedrock, a session that has an `s3_mount` or `s3_object` resource reports such trouble through `session.error` events. These events report a failed mount, a failed copy, or a `working_directory` that cannot be created. They can report other causes too, so Kwame should not treat those three as the full list. Because a Create Session request with `initial_events` in such a session does not wait for the sandbox, he watches for `session.error` events after the create call returns.